An eager student has installed a new AI tool over the weekend and wants to paste in Monday's client file. His clinic director stops him.

The README of Claude for Law School Clinics, a plugin from Anthropic's anthropics/claude-for-legal repository, says four ethical and confidentiality preconditions must be confirmed with the supervising attorney and the school's IT / ethics office before use on real client matters:

1. The Claude account tier and its data retention and training policies.
2. Client consent and disclosure practices for AI-assisted work.
3. How privileged and confidential material will be handled.
4. Whether any practice areas involve heightened confidentiality.

"Do not skip this step," the README says. The professor's one-time setup, `/legal-clinic:cold-start-interview`, captures these decisions as Part 0, before any other configuration.